"If I name nobody as administrator, won't we lose control of our own key?" The developer of a museum audio-guide writer has paused the AWS key wizard on a screen listing IAM roles.

Leaving it blank is correct for a key meant for Claude's customer-managed encryption keys (CMEK), the feature that uses a key from your AWS KMS. The CMEK key policy, pasted in later at the **Edit key policy** step, opens with this statement:

```json
{
  "Sid": "AccountRootAdmin",
  "Effect": "Allow",
  "Principal": {
    "AWS": "arn:aws:iam::<AWS_ACCOUNT_ID>:root"
  },
  "Action": "kms:*",
  "Resource": "*"
}
```

With `<AWS_ACCOUNT_ID>` replaced by the museum's AWS account ID, `AccountRootAdmin` allows `kms:*` to that account, which is full admin control. Because the policy already covers administration, he selects no key administrators on **Define key administrative permissions** and clicks **Next**.